Kwame, a front-end developer at a software startup, has a launch page written in HTML, CSS and JavaScript. The growth team works in Unbounce, so he has to turn his code into a page there, add a variant, and revise that variant later.

For this he can use the Unbounce Landing Page Builder plugin from the Claude marketplace. Its mcp-page-authoring skill gives best practices for authoring a Classic Unbounce landing page from HTML/CSS/JS through Unbounce MCP. The skill names three tools:

```
create_page_from_html
create_variant_from_html
update_variant_from_html
```

The names line up with Kwame's three steps of creating the page, creating a variant and updating it. This skill concerns Classic pages, and the plugin handles AI Builder v1 pages in a separate skill, mcp-ai-builder-authoring.